**Which agent fills `files/charts/` and `files/data/`**

PNG images in `files/charts/` and data summaries in `files/data/` both come from a single step of the Claude Agent SDK's Python research demo: the step where metrics are extracted and charts are generated. The helper agent that performs it works with the `Glob`, `Read`, `Bash` and `Write` tools. Within the Multi-Agent Research System, found as `research-agent` in the `anthropics/claude-agent-sdk-demos` repository, that subagent is called the Data Analyst.